SEP-2106, a Model Context Protocol (MCP) proposal created 2026-01-06 and now Final, cites two real bugs that resulted from the workarounds FastMCP, a Python SDK for MCP, built for object-only schemas. In issue #2455, `$ref` schemas without `type: object` broke all tools on the server. In issue #2421, unexpected `{"result": ...}` wrapping confused users.